Assistant turns have to contain thinking before a recording can expose history edits that break preserved thinking, the Claude API check on replayed reasoning. When recording conversations purely to test the application, give the model problems that require reasoning, or raise its effort for the recording. Leave the rest of each request the way production builds it. The effort setting is `output_config.effort`, and on Claude Fable 5.2 it is raised like this:

```json
{"output_config": {"effort": "max"}}
```